# The `cwd` relevance signal in Claude Code

Claude Code can suggest a plugin from an organization's marketplace when a session matches patterns, called signals, that the marketplace operator lists under `relevance.signals` in the plugin's `marketplace.json` entry. The `cwd` signal holds glob patterns for the session's working directory. It differs from the other signals in timing: `cwd` alone can match at session start, before the user has sent a first message.

## How a pattern is compared

Claude Code tests each `cwd` pattern against the working directory written as an absolute path. If the session is inside a git repository, it makes a second comparison, against the working directory's path relative to the repository root. Matching ignores letter case and normalizes separators to forward slashes.

A pattern covers the directory it names and the whole tree beneath it. Writing `infra`, `infra/`, or `infra/**` therefore produces the same result:

```json
"relevance": {
  "topic": "Terraform",
  "signals": { "cwd": ["infra"] }
}
```

## What a match at startup shows

When a `cwd` pattern matches at session start and the plugin isn't installed, the user sees a one-line notification such as:

```text
plugin suggestion: terraform-helpers@your-marketplace · /plugin
```

In the terminal, this requires that an administrator has allowlisted the marketplace in managed settings.

The notification shares a frequency limit with the spinner tip, the install message shown below the spinner while Claude responds. Counting both together, a given plugin is suggested no more than once every three sessions. After the two have shown the plugin a combined two times, the session-start notification stops appearing. Installing the plugin ends both.